A software shop sells a catering-quote agent to three restaurant groups, and each reaches Claude a different way: directly, through AWS, or through Google Cloud. The agent depends on a fast model pausing to get a plan from a stronger one, so the shop needs to know where that works.

The mechanism is the advisor tool, and it is available in beta on all three: the Claude API, Claude Platform on AWS, and Claude Models on Google Cloud (Anthropic managed). On the Claude API and on Claude Platform on AWS, both the Messages API and Claude Managed Agents support it in beta. On Google Cloud (Anthropic managed), it is listed for the Messages API. A build that adds the `advisor_20260301` tool to a Messages API request, with the `advisor-tool-2026-03-01` beta header, therefore uses an API that all three platforms list.